**New to this. Our Claude for Government Analytics API results show people with lots of tokens and requests but an estimated cost of zero. How can usage be free?**

Those members' usage is most likely on an Anthropic-managed tier. Claude for Government has two kinds of seat tier, Anthropic-managed and self-managed, and the `amount` field in `/cost` rows covers only usage on self-managed tiers.

If your agency buys seats, usage on Anthropic-managed tiers is covered by the seat price. It isn't free, but it adds `0` to `amount`. The API's token and request figures still include that usage, which is why you can see activity with no cost beside it. For the self-managed usage that `amount` does cover, the number is an estimate in US cents, not your invoice.